**Patch first, switch generators later**

Patching the generated schema to JSON Schema 2020-12 was the preferred short-term fix for the Model Context Protocol (MCP) specification's own schema, which was produced by the draft-07-only `typescript-json-schema` package. Moving to a generator with 2020-12 support was favored as the follow-up step. A third possibility, leaving the draft-07 schema unchanged, was also listed but was not the author's preference. The patch approach had already been applied in the pull request for the proposal that laid out these choices, SEP-1613 (created 2025-10-06).